Two engineers report to Olu, their team lead, that plugins from catalogs they had already registered in Claude Code no longer load. Olu wants to send the administrator a precise request for each case.

The `/plugin` **Errors** tab puts a guidance line with the error, and its wording identifies which managed setting blocked the marketplace (the plugin catalog) at load time.

* Allowlist, `strictKnownMarketplaces`: the guidance shows the allowed sources, or reads `Contact your administrator to configure allowed marketplace sources`.
* Blocklist, `blockedMarketplaces`: the guidance reads `This marketplace source is explicitly blocked by your administrator`.

The first engineer sees a list of allowed sources, so her marketplace is missing from the allowlist. The second sees the "explicitly blocked" wording, so the blocklist names his. Olu reports each case under the matching setting.